Adaptive thinking is the mode in which Claude determines whether to think and how much. Claude Managed Agents runs agents in this mode on every model apart from the Claude 4.5 models, which get extended thinking. The developer doesn't request it, since Managed Agents sets the thinking configuration and an agent carries no `thinking` field. In the Messages API, the same mode is the `type` value `"adaptive"`.